**Q: I'm new to this. Is there a hook in the PHP client for running my own code before and after each call to Claude? Does it have to be a class?**

The hook is called middleware, and a class is optional. In the Anthropic PHP SDK, middleware wraps your code around every HTTP request that the client sends. It comes in two forms:

- a callable whose parameters are the request and `$next`, which continues the chain and sends the request
- an object whose class implements `Anthropic\Middleware`, with a `handle()` method that has that same signature

Both go in the `middleware` request option. With your own class `TracingMiddleware`, registration is:

```php
$client = new Client(requestOptions: ['middleware' => [new TracingMiddleware()]]);
```